**Q: I want my Python agent to use the same default tools as Claude Code. Is there a shorthand for that set, or do I have to spell out every tool name?**

The Python Agent SDK has a shorthand called `ToolsPreset`, the preset tools configuration for using Claude Code's default tool set. It is a `TypedDict` with two keys, each allowing a single literal value: `type` must be `"preset"` and `preset` must be `"claude_code"`.

```python
class ToolsPreset(TypedDict):
    type: Literal["preset"]
    preset: Literal["claude_code"]
```

A `TypedDict` is a plain dict at runtime, so you write the value as a dict literal:

```python
{"type": "preset", "preset": "claude_code"}
```

Note the underscore in `"claude_code"`; it is the only preset name that the type defines.